**Timing of Allow API keys and sign-ins from any organization**

**Allow API keys and sign-ins from any organization**, the setting that lets Claude Code cloud sessions use any organization's keys, takes about 15 minutes to take effect after you turn it on. Once that time has passed, start a new session. Turning it off takes about 15 minutes as well, and sessions that start or resume before then can keep using other organizations' keys until they stop. Enabling the setting isn't recommended, because it removes a security protection for everyone in the organization.